Amara is a computer science student who has an afternoon to understand how an agent built on Claude is put together. The larger sample projects she has opened mix in web servers and browser code, and she can't tell which parts are essential.

The smallest starting point in Anthropic's Claude Agent SDK demos repository is the Hello World demo. It is a simple getting-started example whose purpose is to help you understand the basics of the Claude Agent SDK. Its directory is `hello-world`:

```bash
git clone https://github.com/anthropics/claude-agent-sdk-demos.git
cd claude-agent-sdk-demos
cd hello-world
```

The README in that directory explains setup and usage. Amara needs the Bun runtime (or Node.js 18+) and an Anthropic API key. Hello World, like the other demos in the repository, is for local development only and should not be deployed to production.